Before adding anything new to Claude, a freelance translator likes to know exactly which actions it brings along. She is planning a stay in a rented house in Europe and wants to check what a holiday rental plugin can actually do. The Claude marketplace listing for Novasol answers this under its "Tools" heading, which names a single tool:

```
search-properties
```

The name matches the scope the listing describes, which is self-catering holiday rental search only, across thousands of bookable properties in 18 European countries. No booking or payment tool appears there, and the listing states that the plugin does not cover any booking or payment action. To search, she tells Claude her destination, dates, number of guests, budget and must-have features.